**Choosing a temperature when the watermark matters**

*Q: What temperature value should I send to Claude Opus 4.5 so the generated text keeps its AI marking? Higher or lower?*

Send no value at all. When your output needs to carry Anthropic's text watermark, leave `temperature` out of the Claude API request, and leave out the other two sampling parameters, `top_p` and `top_k`, as well. A request that sets any of the three to a non-default value might produce text without the watermark, so omit the fields instead of tuning them.

The rule holds for Claude Opus 4.5 and also for Claude Opus 4.6, Claude Sonnet 4.6, Claude Sonnet 4.5, Claude Haiku 4.5, and Claude Opus 3 (model access on request).